**I've dug through `session.thread_created` for a phase ID and can't find one. Where is it hiding?**

It doesn't exist. The Claude Managed Agents (beta) API offers no field and no event that ties a workflow run's thread to a phase. The `session.thread_created` event links a thread to its run through `workflow_run_id`, but not to a phase of that run.

To show progress, follow the phase events instead: `workflow_run.phase_started` and `workflow_run.phase_ended` arrive on the session's event stream as the workflow enters and leaves phases. Each names its phase by `workflow_run_phase_id`, which you look up in the `phases` list of `workflow_run.created`. Be ready for an ID missing from that list, since the API doesn't guarantee a match.